**Two consequences of Claude Sonnet 5.6's higher image limits**

The per-image limits of Claude Sonnet 5.6 are 2,576 pixels on the long edge and 4,784 visual tokens. Claude Sonnet 4.6, Sonnet 4.5, Sonnet 4 and Haiku 4.5 stop at 1,568 pixels and 1,568 visual tokens. The first consequence is cost: a 2,000×1,500 image uses about 2.5 times as many tokens. The second is accuracy: code that rescales point or bounding-box coordinates has to use the higher limits, since the lower ones can yield wrong coordinates and no error appears.